**Using a different proxy from the one in the OS settings**

An administrator who wants Claude Desktop on 3P to disregard a device's operating system proxy settings and use a chosen proxy can do so through managed configuration. The choice applies to the desktop app and to the Claude Code engine it runs as its agent, and on macOS and Windows it also reaches the sandboxed shell that runs task commands. This is called pinning a proxy, and it uses either the `egressProxyUrl` key or the `egressProxyPacUrl` key. On releases older than 1.44121.1, neither key has any effect and the OS settings stay in charge.